Creating a custom Claude skill in Python means passing a whole folder of skill files to the Skills API. With Anthropic Python SDK 2.x, two imports cover this, one for the client from `anthropic` and one for a directory helper from `anthropic.lib`:

```python
from anthropic import Anthropic
from anthropic.lib import files_from_dir

client = Anthropic(api_key=API_KEY)
skill = client.skills.create(
    display_name="My Skill",
    files=files_from_dir("path/to/skill")
)
```

`API_KEY` stands for your Anthropic API key. The helper that takes the directory path and feeds the `files` parameter is `files_from_dir`.